Every step in a chemistry-lab protocol assistant ends with a wait, often 45 minutes while a sample heats. To stop Claude Sonnet 5.5 from reprocessing the conversation at full price, the developer wrote a timer that pings the Claude API throughout each wait.

Those pings are keep-alive requests: extra calls that refresh the 5-minute prompt cache, where the repeated prompt prefix is stored. For this rhythm the 1-hour cache duration costs less.

Anthropic's September 2026 triage measurements on Claude Sonnet 5.5 put a pause before every turn, then re-billed each keep-alive session's tokens at 1-hour prices. Keep-alive came out 7% more expensive at 6-minute pauses (two runs; a third had timeouts), 9% to 10% more at 20 minutes, and 66% to 73% more at 45 minutes. The developer should remove the timer and use the 1-hour setting from the first request.